Reading an organization's default Claude Code managed settings through the Claude API requires a specific credential. The beta endpoint `GET /v1/organizations/claude_code/managed_settings/rbac_group_default`, open only to Claude Enterprise organizations, authenticates the caller with an Admin API key issued at the organization level. That Admin API key must have the scope `read:claude_code_managed_settings`.